Gmail problems with label queries, machine noise and credentials are documented in `gmail-inbox-traps.md`, and QuickBooks summary objects that disagree with their own rows are documented in `quickbooks-report-traps.md`. These two connector-specific files hold the detail behind the broader guidance on missing data in Anthropic's Small Business plugin, and both are listed at the end of its shared file `small-business/shared/absent-is-not-zero.md`.